**Q: What does the simplest wrapper look like for exposing a native C++ class to C#?**

Pattern 1, Basic Wrapper Structure, in the Zoom plugin's UI Integration Guide for Zoom Video SDK Windows uses a C++/CLI `public ref class`, a managed class that C# can consume, holding a raw pointer to the native object. Its header merely forward-declares the native type. The native SDK's headers are included only in the `.cpp` file, where the wrapper's methods call through the pointer. An abridged version:

```cpp
// MyWrapper.h (C++/CLI)
class NativeClass;  // Don't #include native headers here!

public ref class ManagedWrapper {
private:
    NativeClass* m_pNative;  // Raw pointer to native object
public:
    bool Initialize();
};
```

```cpp
// MyWrapper.cpp
#include "native_sdk.h"  // Include native headers in .cpp only!
```